A solo developer ships a screenwriting app for iPhone and Mac, and it calls Claude using App Attest. She wants to add a feature that reviews plot consistency across a whole script, and an old note in her backlog says to check whether the app can reach the stronger models.

As of January 5, 2027, iOS and macOS apps that use App Attest can call Claude Opus 5.6 and Claude Fable models on Claude Platform. Her app meets both conditions: it runs on those operating systems and uses App Attest.

Claude Opus 5.6 (`claude-opus-5-6`) is the suggested starting point for most workloads. Claude Fable 5.2 (`claude-fable-5-2`) is for demanding reasoning and long-horizon agentic work, or for when her evals on Claude Opus 5.6 at higher effort still fall short.